`kubectl get secret` with a JSONPath filter prints the domain of an MCP tunnel (Claude Platform research preview) after a programmatic-access Helm install. That domain is needed to verify the deployment.

```bash
kubectl -n mcp-tunnel get secret mcp-tunnel \
  -o jsonpath='{.data.tunnel-domain}' | base64 -d
```

The Claude Console shows the same value on the tunnel's detail page. Open that page from `platform.claude.com/workspaces/default/resources/mcp-tunnels`, and choose the workspace that holds the tunnel in the sidebar's workspace picker.